Who manages your Claude offering on Google Cloud, Google or Anthropic? The answer picks the NuGet package for a C# application. If Anthropic manages it, the offering is Claude Models on Google Cloud (Anthropic managed), and you use the beta `AnthropicGoogleCloudClient` from `Anthropic.GoogleCloud`. If Google manages it, the offering is Claude Models on Google Cloud (Google managed), and the Anthropic C# SDK package to install is `Anthropic.Vertex`.